The formula injection defense in the tabular-review skill's Excel Output Spec (corporate-legal plugin, anthropics/claude-for-legal) is to prefix cell text with a single quote:

```
'=SUM(A1:A10)
```

Written this way, the cell shows `=SUM(A1:A10)` as text and does not execute it. The prefix applies to every cell holding text sourced from a document, a tool result or a user paste. Column headers that Claude controls and computed values that it produces are considered safe.